A retired school librarian has grown wary of money apps. Whenever she looks up a simple budgeting question, she suspects the answer is steering her toward a new card or loan that someone is paid to promote.

Her concern bears on how Anthropic describes Personal Finance in Claude, the feature announced on November 5, 2026 that answers questions from bank and card accounts a user connects. Like the rest of Claude, it has no ads or sponsored recommendations. It also doesn't offer credit cards, loans, or savings accounts of its own. Anthropic's stated reason is "so your money questions get a straight answer." When she asks "How much could I save each month?", the reply is drawn from her balances and transactions, with no in-house product attached.